Spending on a car-repair diagnostic agent keeps climbing, and the developer only has guesses about why. One suspect is the long service handbook that accompanies each mechanic's question to the Claude API.

Two cost strategies for agents built with Claude address this. The first is prompt caching, which reduces the cost of repeated context. The handbook is such context, since the same text is sent again and again. What a cache read costs differs by model; on Claude Opus 5.6 it is $0.20 per million tokens against $4 for base input.

The second is monitoring usage patterns. Tracking token consumption identifies where optimization is possible, replacing guesses with numbers. Usage tracking is available in the Claude Console at https://platform.claude.com/, so the developer can look there before and after turning on caching.